`claude_code_quick_web_setup_enabled` marks a change to an organization's Claude Code quick web setup setting in the Claude Compliance API. It is the `type` of an entry in the `updates` array of a `ClaudeOrganizationSettingsUpdated` activity, which `GET /v1/compliance/activities` returns. The entry's optional `current_value` and `previous_value` fields hold the setting after and before the change as a boolean or null.

```json
{
  "type": "claude_code_quick_web_setup_enabled",
  "current_value": true,
  "previous_value": false
}
```